Every parts lookup in an auto-repair agent on Claude Sonnet 5.6 is followed by a note: "Confirm the part fits this model year." To keep transcripts neat, the shop's developer strips the previous note before the next request, and cache hits stop at that spot.

Claude API prompt caching matches on the exact prefix, so removing a note is a history edit and the cache misses from there onward. On Claude Sonnet 5.5 and 5.6, Claude Opus 5.5 and 5.6, Claude Fable 5.1 and 5.2, Claude Mythos 5.1 and 5.2, and Claude Haiku 5.5, every later thinking block is invalidated too.

Old notes must stay. Sending each as a `role: "system"` message with `clear_at: "next_user_message"` (beta `mid-conversation-system-clear-at-2026-08-21`, on supported platforms) lets it render for one turn, then remain at no input-token cost. Claude Sonnet 5.5 can ignore reminders sent after every tool result.